**I group by a tag, and my lookup still finds nothing**

*Ruby script against the Usage and Cost Analytics API. The call succeeds, but every time I read the tag value from a row, it seems to be missing.*

Two causes can produce this in the beta reports by project tag (header `analytics-usage-cost-2026-08-24`). First, confirm that the grouping really is in the request, because `tags` is `null` on every row unless you group by a tag. Ruby and Go show that as `nil`, Python as `None` and Java as `Optional.empty()`; C# and Go call the field `Tags`.

If `tags` is populated, suspect the spelling in your lookup. Print one row and note how the key is written. Rows show the tag key as it's stored, and code that reads it with another spelling sees no value on any row.